A blank or black region, or the app's own shell showing after joining a meeting, can mean that Zoom's interface is being drawn behind a React or Next layout. This can happen in single-page apps built on Zoom Meeting SDK Web Client View, the full-page embedded meeting. According to the Zoom plugin's `zoom-meeting-sdk-web-client-view` skill, the developer should have the meeting container fill the viewport and stack over any other fixed elements. That container is `#zmmtg-root`, which the SDK adds automatically.